How little of a long run's input can be paid for at full price? An engineer on a spreadsheet-to-web-app converter asks this while setting a target for the coding agent behind it. Anthropic's August 2026 statistics on prompt caching in Claude API agent loops show the high end. Counting organization-days, each one organization's usage on one day, the top decile read 95.9% or more of input tokens from the cache for coding. For support, research, data and other agents the top-decile threshold was 94.2% to 94.8%. A separate six-hour sample looked at individual coding requests with 25 or more prior tool calls: 92% of input was read from cache, 7% was written to it, and under 1% was uncached. The engineer can treat roughly 96% as a best-in-class mark and compare deep-run requests against that 92/7/under-1 split.